**How far back a late result can invalidate cached content**

Usually not at all, since the Claude Messages API takes an async tool's late result at the end of `messages`. The reach grows in two cases. Invalidation can start at the previous result when the response before the late result was empty or was omitted from the conversation. It can start at the call's most recent result ahead of a `compaction` block when the late result directly follows a response ending at that block. Those are the exceptions to watch when using prompt caching with late results.